Claude's inline visuals, which Claude builds inside a chat answer, are diagrams, charts and tools. They are not image generation. Many of them are interactive and can include sliders, draggable points, buttons and even sound. The feature is available on all plans while it is in beta, on claude.ai on the web and in the Claude desktop apps, with no mobile support yet.